**Deploying, watching and listing pods in one paste**

To push an edit to a Helm-installed Claude Enterprise MCP tunnel and see the result without separate steps, you need an upgrade, a rollout watch and a pod list. Those are `helm upgrade`, `kubectl rollout status` and `kubectl get pods`, linked by `&&`. Shown here for the default name `mcp-tunnel`, with placeholders for your recorded chart version and digest:

```bash
helm upgrade mcp-tunnel \
  oci://us-docker.pkg.dev/anthropic-public-registry/charts/tunnel:<chart-version>@<chart-digest> \
  -n mcp-tunnel \
  -f values.yaml &&
  kubectl -n mcp-tunnel rollout status deployment/mcp-tunnel &&
  kubectl -n mcp-tunnel get pods -l app.kubernetes.io/component=gateway
```

Keep the full `values.yaml` in the command, because `--reuse-values` can preserve a deleted route.